An auction-house app keeps its catalogue ready between lots with a background call capped at one token, and a line of code throws that stray token away. The developer assumed that the model had to produce something for the call to count.

The call is a keep-alive request for the Claude API's 5-minute prompt cache, which stores a repeated prefix such as the catalogue. It can ask for nothing at all: resend the unchanged prefix and set `max_tokens: 0`.

Anthropic's cache duration test on Claude Fable 5.1 used both forms. The August 23, 2026 runs sent `max_tokens: 1`. The August 26, 2026 runs sent `max_tokens: 0`, and every keep-alive request that was answered refreshed the cache, with a response reporting no output tokens. That result covers answered requests only, so refused or abandoned ones still need handling.